Requesting camera permission, closing other camera apps and checking the network are the three suggested responses to video trouble in a Zoom Meeting SDK app. The first fits a black screen caused by denied permission, the second fits video that never starts because the camera is already in use, and the third fits a poor picture caused by low bandwidth. All three appear under the heading "No Video" in the Meeting SDK troubleshooting guide of the partner-built Zoom plugin for Claude.